Tuan Wang keeps separate server lists for two clients he consults for. He wants to switch between them in `mcpdo`, the experimental MCP client in `@modelcontextprotocol/inspector`, and he has been hunting through the help output for a command that adds a new server.

No such command exists. `mcpdo` cannot modify its catalog, the saved list of servers, so Tuan opens the file in an editor and changes it there. By default that file is `~/.mcp-inspector/mcp.json`. To point at a different one, he uses the `--catalog` flag or the `MCP_CATALOG_PATH` environment variable:

```bash
export MCP_CATALOG_PATH=~/clients/north/mcp.json
mcpdo servers/list
```

The catalog behaves in `mcpdo` exactly as it does for the other Inspector clients, with the same default location and the same overrides.